**I've built plenty of real-time apps, but not on Zoom. How should I model participants and streams in a React Native app that uses the Video SDK?**

The Video SDK React Native runbook in the partner-built Zoom plugin for Claude (anthropics/knowledge-work-plugins) has three rules for event and state handling. First, keep participant state keyed by user/session IDs. Second, reconcile the subscribe and unsubscribe transitions for each kind of stream: video, audio and share. Third, treat reconnect events and device-change events as first-class state transitions. In practice, that last rule means a reconnect or a change of device has its own place in your state logic alongside the other transitions your app handles.